**Questions about telling your Plugins API uploads from someone else's**

After an upload through the Claude Plugins API fails ambiguously, you may find a plugin or version that could be the one you sent. These answers cover how to decide.

*What marks an upload as mine?*
Look at `created_by` on the plugin or version. It is yours if that field is an `api_actor` carrying the `api_key_id` of the key you uploaded with.

*Where do I find my key's `api_key_id`?*
An earlier upload made with the same key shows it. Read that upload and note the ID.

*This is the key's first upload, so I have no ID. What now?*
Compare the version's `release_notes` with the text that you sent.

*Our nightly job and our hotfix job use one key. Is the ID enough?*
No. A matching `api_key_id` cannot show which of the runs sharing the key made the upload, so compare `release_notes` as well. This only works when every build has its own value. Notes such as "nightly build 412" and "hotfix build 57" can be told apart, while "automated upload" on every build cannot.

*I am looking at a plugin, not a version. Which notes do I compare?*
Read the version named by the plugin's `latest_version_id` and use its `release_notes`.

*The comparison is needed, but `release_notes` is `null`. Can I assume the upload is mine because the timing fits?*
No. When the value is `null`, or when you cannot tell for any other reason, treat the plugin or version as not yours. After Create a version, that means sending the upload again if no other newer version is yours, and accepting that a duplicate version may result.